Jorge installs commercial kitchens and is about to have a bid written up for a restaurant group. He wants to know whether he will receive a Word file, a PDF, a page to view, or all three.

In Anthropic's Small Business plugin, this is decided at Step 5 of the `proposal-builder` skill, which the plugin-wide document format preference governs. That preference is the owner's stored choice of how outgoing documents are delivered. According to `shared/document-format.md`, DOCX and PDF versions are produced only when the preference calls for them. The HTML artifact, a styled page shown in the conversation, is the default and is always offered regardless.

With no preference stored, Jorge gets the page. If his `Output preference` line says `docx`, he gets the Word document, and the HTML page is still offered.